**Placement map: where each multiagent setting lives in Claude Managed Agents (beta)**

A coordinator is an agent that delegates to other agents, and its roster is the list of agents it may call. Its settings are split between the saved agent and the session.

| Goal | Where it is written |
|---|---|
| Allow delegation | Top-level `multiagent` with `"type": "multiagent_20261001"` on `agents.create()` or `agents.update()` |
| Name the roster | `multiagent.subagents.predefined_agents` |
| Add an advisor, a model consulted mid-turn | The `advisor` member of the `multiagent` block |
| Turn dynamic workflows off | `workflows: {"type": "disabled"}` in the `multiagent` block |
| Say when a workflow run starts | A line in the coordinator's `system` prompt |
| Limit spending with workflows on | A budget on `sessions.create()` |
| Adjust the coordinator for one session | `agent_with_overrides` when the session is created |

Three placements are easy to get wrong. Multiagent is not a `tools[]` entry. An advisor is not a roster entry and is written as `advisor: {"type": "enabled", "model": ...}`. The roster is not repeated on `sessions.create()`, because the platform reads it from the coordinator's config.

Leaving `workflows` out does not turn the feature off, since it is on by default for this type. A team that wants workflows writes `{"type": "enabled"}`, adds the prompt line and budgets the session. A team that does not want them, or has to keep the agent's cost down, disables them explicitly.

The last row has a boundary. Overrides reach the coordinator and the copies it spawns through a `{type: "self"}` entry. They do not propagate to roster agents referenced by ID, which run as they were created.

Amazon Bedrock is the exception to the map: `multiagent` there takes only the `coordinator` type, and advisor models are not available.